**Review comments: a nightly plugin inventory filter in Python**

This function belongs to a job that reads plugins from the Plugins API in a Claude Enterprise organization and picks those needing security review. Each `plugin` is a parsed object from `GET /v1/organizations/plugins?limit=100`.

```python
def needs_review(plugin, last_run):
    if plugin["updated_at"] <= last_run:
        return False
    scan = plugin["content_scan"] or {}
    return scan.get("assessment") == "fail"
```

**Comment 1: drop the early return.** `updated_at` usually reflects new content or a new served version, but it misses things. It stays still when only `content_scan` changes, for instance when a verdict arrives later. A waiting version moves it when served and not necessarily when stored, so compare `latest_version_id` against the previous run. Evaluate every plugin on every run.

**Comment 2: the caller must read all pages.** Keep paging until `next_page` is `null`. A plugin removed by a Git synchronization or an account deletion vanishes with no event, and only the complete list reveals its absence.

**Comment 3: the test is too narrow.** Flag a `reach` of `remote`, which covers plugins that declare an MCP server or a CLI. Flag assessments of `warn`, `fail` and `unknown`, and a `status` of `errored`. Keep `warn`: it can be a failed scan that someone allowed in claude.ai, so omitting it means accepting every such allowance.

Suggested revision:

```python
def needs_review(plugin):
    scan = plugin["content_scan"] or {}
    return (
        plugin["reach"] == "remote"
        or scan.get("assessment") in ("warn", "fail", "unknown")
        or scan.get("status") == "errored"
    )
```